Olga operates a server that keeps dozens of agent sessions open while analysts read results and think about their next question. Many of those sessions have pulled in large tool outputs, and she has been restarting them on a schedule to free memory.

Updating the Claude Agent SDK for TypeScript addresses part of this. Version 0.3.329 improved the memory use of idle SDK sessions: after 30 seconds idle, large tool result data that no model request reads is released.

Two limits apply. Only large tool result data that no model request reads is released, and the release does not happen while Remote Control is on. Olga moves to 0.3.329 or later and expects the savings only in idle sessions where Remote Control is off.